**Lifetime and validity claims of the Claude sign-in ID token**

The ID token issued by signing in with Claude, a Beta Service, is a signed JWT with a 10-minute life counted from issue. Four claims describe its timing and identity:

- `iat`: when it was issued
- `exp`: when it expires
- `nbf`: the time before which it isn't valid
- `jti`: a unique ID for this token

An app validates the token first and only then uses any claim inside it.